`/legal-builder-hub:skill-installer` is the command in Anthropic's Claude for Legal for testing a community skill in one's own environment. Before installing any skill, the hub runs `/legal-builder-hub:skills-qa` against it. That check scores the skill against the Legal Skill Design Framework, which consists of nine design parameters, three legal failure modes and a trust-surface check. Anything that fails is rejected.